Two weeks into building a parking-permit portal, a coding agent has left behind a scatter of notes written whenever something seemed worth saving. When a run is cut short, the next one can't tell from those scraps where the work stopped.

The notes are files from the Claude memory tool, which lets Claude keep files under `/memories` that persist between sessions while the developer's application stores them. For software projects spanning multiple agent sessions, the advice is to set these files up deliberately instead of writing them ad hoc as work progresses.

The multisession pattern has three parts: an initializer session creates the files, later sessions open by reading them, and each session updates the progress log before it ends. Arranged this way, memory becomes a recovery mechanism, because every new session resumes from the state that the previous one recorded.